"Come up with starting use cases for AI", a lesson in the Claude Academy course AI Fluency for Scientists (beta), closes on one key takeaway with three parts. Know which work you want AI to help with and which work you will keep. Put that decision in writing. Then update it as you learn more.